`event.type` drives the Python SDK loop for a Claude API stream with server-side fallback, the beta feature that retries a refused request on another model. Four cases are handled: `message_start` records the model, `content_block_start` updates it for a `fallback` block, `content_block_delta` prints text deltas, and `message_delta` reports the stop reason. Here `stream` comes from `client.beta.messages.create` with `stream=True`.

```python
model = None
for event in stream:
    match event.type:
        case "message_start":
            model = event.message.model
        case "content_block_start":
            block = event.content_block
            if block.type == "fallback":
                model = block.to.model
        case "content_block_delta":
            delta = event.delta
            if delta.type == "text_delta":
                print(delta.text, end="", flush=True)
        case "message_delta":
            print(f"\n{model} {event.delta.stop_reason}")
```